**Exercise: pick the credential route for a Claude Managed Agents agent**

Two routes exist for a non-MCP API or CLI that needs a secret. A vault `environment_variable` credential gives the agent's shell an opaque placeholder and swaps in the real value at egress. A host-side custom tool moves the call to your orchestrator, the process reading the session's event stream, which executes it with its own credentials. Choose a route for each case.

1. The agent runs in a cloud environment and calls a REST API whose client accepts any string as a key.
2. The same agent and API, now in a self-hosted sandbox.
3. A cloud environment, with a CLI that checks the key's format locally before it sends a request.
4. The call depends on a binary that exists only on your host.
5. A teammate suggests skipping both routes and adding the key to the first user message.

**Answers**

1. Check the vault credential first. It is the first-class option in cloud environments, and nothing in this case rules it out.
2. Use the custom tool. Self-hosted sandboxes do not yet support `environment_variable` credentials.
3. Use the custom tool if the format check rejects the placeholder, since the vault route fails for such a client.
4. Use the custom tool, because host-side binaries fall outside what the vault credential covers. The same answer applies to a secret that must never leave your infrastructure.
5. Decline. Prompts and messages are saved in the session's event history, come back from `events.list()`, and are included in compaction summaries, so they must never hold an API key.